Placing a sales spreadsheet inside a Claude Managed Agents session begins before the session exists: the file is uploaded first, and the upload's ID is then handed over at session creation along with an absolute location for it.

```ts
const uploaded = await client.beta.files.upload({ file })
const session = await client.beta.sessions.create({
  /* ... */
  resources: [{ type: 'file', file_id: uploaded.id, mount_path: '/sales.csv' }],
})
```

This TypeScript example describes the mount as a resource of type `'file'`. The upload call is `client.beta.files.upload`, the list of mounts is `resources`, and the location field, which has to be absolute, is `mount_path`.